**Q: I wrote my parser assuming the Compliance API's organization settings endpoint returns a bare list of settings. Is that right?**

No. A 200 response from `GET /v1/compliance/organizations/{organization_id}/settings` is a JSON object, and the list of settings sits inside it. The object has four top-level fields: `api_keys`, `organization_id`, `settings` and `type`. The value of `type` is `"effective_organization_settings"`. With the two arrays emptied for brevity, the outline looks like this:

```json
{
  "api_keys": [],
  "organization_id": "organization_id",
  "settings": [],
  "type": "effective_organization_settings"
}
```

Have your parser read the `settings` field for the settings currently in force. The `api_keys` field is a separate array that lists the Compliance API keys configured for the organization hierarchy, ordered by creation time ascending.